Compaction summaries from Claude Opus 5.6 came out longer than those from Claude Opus 5.5 when Anthropic tested the feature, which is in beta. A compaction summary is the text that the model writes to summarize a conversation. The added length ran into low limits: with `max_tokens` at 4,096, Claude Opus 5.6 often returned no summary at all for a long conversation. A limit that low leaves too little room on this model.